**`dotnet user-secrets` for the C# MCP client's API key**

`dotnet user-secrets` is the command that stores the Anthropic API key for the C# example client for the Model Context Protocol (MCP). It runs twice. `dotnet user-secrets init` comes first, and `dotnet user-secrets set` then saves the key under the name `ANTHROPIC_API_KEY`. The key itself comes from the Claude Console and replaces the `<your key here>` placeholder.

```bash
dotnet user-secrets init
dotnet user-secrets set "ANTHROPIC_API_KEY" "<your key here>"
```